The optional prompt in Part 4 of Anthropic's "Ship Your First Managed Agent" workshop is given to Claude Code:

```
make the postmortem open with a one-page exec summary
```

To see the result, the participant starts a new session and asks for the postmortem PDF again. No person edits layout code, since the agent (by default `claude-opus-5-5`) rewrites its own. The workshop README also notes that editing the skill's folder publishes a new version of the skill.